`defer_loading` combined with tool search supports a simple caching pattern in the Claude API. The conversation opens with a small set of always-loaded tools, which are cached. The remaining tools are deferred, meaning they are excluded from the system-prompt prefix, and the model discovers them as it needs them. Since discovery leaves the prefix alone, the same prompt cache hit carries through every turn.